**Why a private key is committed in the sandbox-runtime repository**

A private key checked into a public repository can look like an accident, but the one under `test/fixtures/tls-terminate/` in anthropics/sandbox-runtime was put there deliberately. The test `test/sandbox/mitm-ca.test.ts` works with a self-signed certificate authority (CA), and that CA is stored as the pair `ca.crt` and `ca.key`. The key has no use outside the test suite and "must never be trusted by anything." This test-only pair is called the tlsTerminate test fixture CA.